**What won't I be able to see when my agent uses dynamic workflows in Claude Managed Agents?**

Three things stay out of your client's view. Dynamic workflows (beta, header `managed-agents-2026-04-01`) lets an agent write a workflow, a program that runs many agents in threads and combines what they return. You don't see:

1. The workflow's code.
2. The tool calls the agent makes to start and manage its runs.
3. The result each thread returns to the workflow.

The first has a workaround: you can ask the agent for the workflow. To track a run's state and progress, use the `workflow_run` events on the session's event stream, such as `workflow_run.phase_started` and `workflow_run.status_ended`.